Kenji maintains an internal library, and each morning starts the same way: a pile of new bug reports to sort, several of them tiny fixes he could have skipped reading. He wishes that sorting were finished before he sat down.

Anthropic's Claude Code, Level 2 workshop has a step titled "Have it done before you log on." It teaches participants to put recurring work on a schedule. Claude Code then triages new issues overnight and opens draft pull requests for the small ones, so the results are waiting when the user logs on. Kenji would arrive to sorted issues and drafts ready to look over. Anthropic lists "a scheduled run that has work waiting for you each morning" among the things attendees take away.